A bottle meant to be plastic-free ended up with plastic in two generated descriptions: recycled ocean-bound plastic as the material in the lifestyle version, and a recycled polypropylene cap in the technical one. The feature had been supplied in a Python `context` dictionary under `key_features`, next to `target_audience`. The prompt templates, however, contain only these placeholders:

```text
ORCHESTRATOR_PROMPT: {task}
WORKER_PROMPT: {original_task}, {task_type}, {task_description}
```

Slots named `{key_features}` and `{target_audience}` are absent from both. This happened in the sample run of the Claude Cookbook orchestrator-workers tutorial, published December 19, 2024, where an orchestrator LLM delegates subtasks to worker LLMs.